**When `^` fails and `**` works**

An agent that writes a power with `^`, gets an error and retries with `**` has spent a call discovering syntax. Listing the accepted operators (`**`, `/`, `*`, `+`, `-`) and showing example expressions in the tool description was the remedy the agent itself proposed. A form that succeeded looked like this:

```
(57.95918367346939)**0.5
```

The tool involved was the sample `calculator` in the Claude Cookbook's Python "Tool evaluation" notebook of September 10, 2025, which runs its agent loop with `claude-sonnet-4-6`.